**Seeing what a plugin runs and what its mod registers**

To learn which commands and servers are named in the files of a Claude Code plugin or marketplace, read the `Runs` list printed by `claude plugin validate`. To learn which names a mod, the extension code inside a plugin, registers, use `claude plugin validate --json`, which also marks calls that could register further names. Both outputs were added on November 30, 2026, in version 2.1.333.